# Hosts, Clients and Servers in the Model Context Protocol

An application that uses the Model Context Protocol (MCP) has two roles on its side of the connection, and they are easy to confuse.

The **host** is the application a person actually works in, such as Claude.ai or an IDE. It is responsible for the overall user experience, and it coordinates several MCP clients.

A **client** is a protocol-level component that the host instantiates in order to communicate with a particular MCP server. Each client handles one direct communication with one server. When an IDE works with a travel server and with a second server, the IDE is the single host, and a separate client handles each of the two connections.

## What clients give back

Clients make use of the context that servers provide, but the relationship also runs the other way. A client can provide features to a server, and server authors use those features to build richer interactions.

Elicitation is one such client feature. It gives a server a structured way to ask the user for specific information at the moment it is needed. The alternatives are more rigid: the server can demand every detail up front, or it can fail when something is missing. With elicitation, the server pauses its operation and requests the missing input.

Take a server that books travel. To finalize a reservation, it may need the user's airplane seat preference, the type of hotel room they want, or a contact number. The server asks through elicitation, the client puts the request in front of the user, and the server goes on processing with the new information.